**Choosing a tag report for chargeback in Claude Enterprise**

If every cost that matters should come from project tags alone, request a report by project tag from the Usage and Cost Analytics API. The need is different when a department or client being billed does some work outside claude.ai projects, or when you want to see whose usage has no department assigned. Both cases call for a report that includes chat and session tags, which label chats and Claude Code and Cowork sessions. Eligible Claude Enterprise organizations have that report in beta.